**Is keeping a log of attempts overkill for a solo project?**

*It's just me tuning a small Claude-powered tool against my eval. I try stuff, keep what feels better and don't write anything down.*

Keep the log, even alone. The hill-climbing loop is simple: run a fixed eval, read the failures, change the code, run again. Whether it works comes down to discipline, and two parts of that discipline apply here. You need to know which change produced which effect, and you need a clean record of what was tried. Without them, a score that moved in round four can't be traced to a cause. The `/claude-api hillclimb` workflow leaves the choice of changes to you, but it is firm about attribution and record-keeping.